**Worked example: a return that depends on another order**

This walkthrough follows the `returns` skill in the support desk example of Anthropic's GitHub repository anthropics/single-agent-loop-kit. The example's company, Tamberwick Home, is made up, and the skill is the instruction file that the single-loop version of the agent loads for return requests.

Suppose a customer mentions that an item turned out too small and adds, "send it back if my other order is late."

**Step 1: Settle the condition.** The return depends on a separate question, namely whether the other order is late. The skill tells the agent to settle that question first with the right tool and then act on the answer. The agent therefore checks on the other order before starting any return.

**Step 2: Choose a reason.** Assume the other order is late, so the return goes ahead. The skill offers five reasons: `too_small`, `too_large`, `changed_mind`, `defective` and `other`. The agent is to pick the closest one from what the customer already said, and here that is `too_small`. It does not ask the customer for a reason, because the skill says to ask only when the customer gave no hint.

**Step 3: Start the return.** The agent uses the `start_return` tool.

**Step 4: Report back.** Once the return exists, the agent gives the customer two things: the RMA id, which identifies the return, and the label link.

Had the other order turned out not to be late, acting on the answer would have meant not starting this return.